**1024 numbers per text**

Two input strings yield two vectors of 1024 floating-point numbers apiece in the Python example from Anthropic's Claude Cookbooks embeddings guide. Printed, the vector for "Sample text 1" begins `[0.02012746, 0.01957859, ...]` and the vector for "Sample text 2" begins `[0.01429677, 0.03077182, ...]`. They are held in the list `result.embeddings`, which comes from this call on a Voyage AI client, made with the `voyage-2` model:

```python
vo = voyageai.Client()
texts = ["Sample text 1", "Sample text 2"]
result = vo.embed(texts, model="voyage-2", input_type="document")
```